**What should I be careful about when sending Claude user profile IDs from several AWS accounts and Google Cloud projects?**

Two rules apply on Amazon Bedrock and Claude Models on Google Cloud (Google managed). First, every ID you send must come from a user profile you created. Second, the request must come from an AWS account or Google Cloud project that you linked to the organization that creates your user profiles. Your own code and setup have to uphold both, because on these two platforms a successful response doesn't confirm the ID is one of yours. If you add a new project or account, link it before it starts sending user profile IDs, and tell your Anthropic account team which ones you linked.